**If I split off a Claude Code conversation with `/branch`, can I still rewind code to checkpoints from before the split? One attempt just failed on me.**

Forking a session, for example with `/branch` or the `--fork-session` flag, makes Claude Code copy the original session's file backups into the fork. Those copies are what a `/rewind` code restore in the fork needs.

A copy can fail, for example because the disk is full. Any backup that Claude Code couldn't copy is missing in the fork, and rewinding to a checkpoint that needs it can fail with `No files were restored`. In that case, undo the changes another way: ask Claude to reverse its edits, or restore the files from version control.